A product manager at a language-tutoring company, Tomás, has to pick between two ways of adding live calls. One colleague wants the familiar meeting window that students already know; another wants screens that carry only the company's logo.

The Custom Video guide in the partner-built Zoom plugin, part of Anthropic's knowledge-work-plugins GitHub repository, compares the two options on four points. The Zoom Meeting SDK provides Zoom's UI, Zoom branding, Zoom meetings and full Zoom features. The Zoom Video SDK provides the developer's custom UI, the developer's branding, video sessions and core video features.

The trade-off for Tomás follows directly. Company-branded screens point to the Video SDK, and the team accepts core video features rather than the full Zoom set. If the full feature set matters more, the Meeting SDK supplies it, together with Zoom's look and branding.